**Final steps of a Claude Fable 5.2 migration**

A Claude Fable 5.2 migration closes with measurement and review. Run the effort sweep again, comparing effort levels on your own evals. Claude Fable 5.2 supports all five levels and defaults to `high`. Record new baselines for cost and latency. Then go through the system prompts, skills and other instructions brought over from earlier models, reviewing them as material that was designed for a different model.